**README: packing-list script (PHP, Claude API)**

This repository holds one PHP script that asks the `claude-opus-5-6` model for a weekend packing list and echoes the reply.

*Install.* Two Composer packages are added in one command: Anthropic's PHP SDK, `anthropic-ai/sdk`, and Guzzle at version 7.

```bash
composer require "anthropic-ai/sdk" "guzzlehttp/guzzle:^7"
```

*Script.* Save the following as `quickstart.php` and start it with `php quickstart.php`.

```php
<?php
require 'vendor/autoload.php';

use Anthropic\Client;
use Anthropic\Messages\Model;
use Anthropic\Messages\TextBlock;

$client = new Client();

$message = $client->messages->create(
    model: Model::CLAUDE_OPUS_5_6,
    maxTokens: 1000,
    messages: [
        ['role' => 'user', 'content' => 'Write a packing list for a rainy weekend.'],
    ],
);

foreach ($message->content as $block) {
    if ($block instanceof TextBlock) {
        echo $block->text . PHP_EOL;
    }
}
```

*Imports.* The `require` of `vendor/autoload.php` comes first. `Client` sits directly under `Anthropic`, whereas `Model` and `TextBlock` sit under `Anthropic\Messages`.

*Changing the question.* Edit the `'content'` value. The `messages:` named argument takes a list of associative arrays, and each one pairs a `'role'` with its `'content'`.

*Output loop.* A Claude response carries its content as a series of blocks, and the script prints those that are text blocks. PHP identifies them with `instanceof TextBlock`.

*Notes for ports.* The block test changes with the SDK. A Ruby version iterates over `message.content` and checks `block.is_a?(Anthropic::Models::TextBlock)`. A Java version iterates over `message.content()` and writes `block.text().ifPresent(textBlock -> IO.println(textBlock.text()))`.